**Recipe: record what each overridden session really ran with**

*Problem.* Your Python service starts Claude Managed Agents (beta) sessions with per-session overrides, and later you want to know which configuration a given session used. Looking at the agent resource will not tell you. An `agent_with_overrides` request neither edits the agent nor adds a version, so its changes exist only on the one session it created, and other sessions on that agent never see them.

*Solution.* Log the `agent` object from the create response. It shows the configuration after the overrides have been applied (C# and Go spell it `Agent`).

```python
session = client.beta.sessions.create(
    agent={
        "type": "agent_with_overrides",
        "id": agent.id,
        "version": 1,
        "model": {"id": "claude-opus-5-6", "inference_geo": "us"},
    },
    environment_id=environment.id,
)
print(session.id)
print(session.agent.id, session.agent.version)
print(session.agent.model.id, session.agent.model.inference_geo)
```

*Discussion.* The second `print` gives the lineage: `id` and `version` identify the base agent and the version beneath the overrides. The third gives the effective settings, including the echoed `inference_geo`, which here pins only this session's model requests to US inference. The model `id` appears in the override because `model` is replaced in full, even when the geography is the only thing you mean to change.

The request above names `version` 1, so the overrides are layered on that saved version. Remove the key and the latest version becomes the base, in which case the logged `version` tells you which one that was. Any of `model`, `system`, `tools`, `mcp_servers` and `skills` can be overridden in either case. On Amazon Bedrock, expect most session samples like this one to need changes.